**Is an Anthropic SDK tool runner frozen after I create it? A response got cut off and I'd like another try with more room.**

It isn't frozen. While the tool runner (the beta SDK helper that automates Claude's tool-calling loop) is running, you can change the output token limit. Depending on the SDK, you can also append messages, retry a turn, or edit a tool result before it's first sent.

Your case combines a limit change with a retry. In the Java SDK, calling `setNextParams()` inside the loop discards the message that was just yielded and sends your new parameters:

```java
runner.setNextParams(runner.params().toBuilder()
    .maxTokens(2048)
    .build());
```

Shortening the history is a separate job, done by compacting the conversation. Avoid editing content that the runner already sent, because message threads and preserved thinking can make such edits fail.